**My Managed Agents code has no `response.stop_reason` to check for `"end_turn"`. How do I tell the agent is finished?**

That check comes from the Messages API loop, where deciding when to stop is up to you, for instance by breaking once `response.stop_reason == "end_turn"`. Claude Managed Agents (beta) reports it through an event: the session emits `session.status_idle` when the agent has nothing more to do. In the Python SDK, watch for it on the session's event stream:

```python
with client.beta.sessions.events.stream(session.id) as stream:
    client.beta.sessions.events.send(
        session.id,
        events=[{"type": "user.message", "content": [{"type": "text", "text": task}]}],
    )
    for event in stream:
        if event.type == "session.status_idle":
            break
```